**Routing a hiring question to a financial specialist in Python**

Suppose a chief of staff agent should pass finance questions to a specialist and not answer them itself. With the Claude Agent SDK, that takes a system prompt stating the rule, `"Agent"` in `allowed_tools` (the tool was named `Task` before claude-agent-sdk 0.2), and a working directory whose `.claude/agents/` folder defines the financial-analyst subagent. These options go to a `ClaudeSDKClient`, opened with `async with`.

```python
from claude_agent_sdk import ClaudeAgentOptions, ClaudeSDKClient

options = ClaudeAgentOptions(
    model="claude-opus-5-5",
    allowed_tools=["Agent"],
    system_prompt="Delegate financial questions to the financial-analyst subagent. Do not try to answer these questions yourself.",
    cwd="chief_of_staff_agent",
    setting_sources=["project", "local"],
)
messages = []
async with ClaudeSDKClient(options=options) as agent:
    await agent.query("Should we hire 5 engineers? Analyze the financial impact.")
    async for msg in agent.receive_response():
        messages.append(msg)
```